# Dashboard specification: three prompt cache panels for an agent fleet

The fleet runs coding and support agents on the Claude API with prompt caching. All panels draw on the `usage` fields of each response.

**Panel 1: input tokens split into read, written and uncached.** Draw reference lines from Anthropic's August 2026 aggregate of first-party usage. It counts organization-days that used caching and made at least 10 tool-carrying requests averaging 9 or more prior tool calls. For coding agents, mark 80%, which about 72% of coding organization-days met, and 95.9%, where the top tenth starts. For support agents, the top-decile line lies in the 94.2% to 94.8% band shared with research, data and other agents. Add a filter for requests with 25 or more prior tool calls, where a six-hour sample of coding traffic split 92% read, 7% write and below 1% uncached.

**Panel 2: tokens written per session, beside keep-alive failures.** Keep-alive requests refresh a 5-minute entry during pauses, and a timeout lets it expire. In an Anthropic session on Claude Sonnet 5.5 with 6-minute pauses, two timeouts out of 39 pushed writes to 214,000 tokens, against 80,000 to 85,000 in sibling runs. The session cost 38% more than its 1-hour counterpart. Alert on a jump in writes that follows a timeout.

**Panel 3: estimated saving, with the cache-read price as a per-model input.** The same tokens yield different savings at different prices. Claude Sonnet 5.5's triage sessions saved 86%, a factor of 7.3, at list prices as of October 12, 2026, yet 82% at the launch read price of $0.20 USD per million tokens. Label the panel with the model and price date.